**Q: We used to track which cached chunks to reuse ourselves. Am I correct that after Anthropic's March 2025 update, Claude 3.7 Sonnet picks the cached prefix on its own?**

Yes. Anthropic's March 13, 2025 update simplified cache management in prompt caching, the feature that stores and reuses context between API calls. Under the update for Claude 3.7 Sonnet, when a developer sets a cache breakpoint, Claude automatically reads from the longest previously cached prefix. Developers no longer need to manually track and specify which cached segments to use, because the most relevant cached content is identified automatically. Anthropic said this reduces developer workload and frees up more tokens. At announcement, the feature was available on the Anthropic API and Google Cloud's Vertex AI.